The bill for one run of a festival-planning system, in which separate agents handle vendors, permits and lineups, came out higher than usual. Its developer has two questions: when did spending climb, and which agent was behind it? For Claude Managed Agents (beta), two Inspector tabs in the Claude Console session viewer answer them, for Developers and Admins.

The Session tab shows cumulative cost over time beside the session's details and metadata. When the session has a budget (a spend cap), the tab also shows spend against it. The Threads tab lists every thread with status, context size and cost; selecting one reveals details such as agent, model and context usage. Per-thread figures are rounded independently and exclude the session's running-time cost, so they don't add up exactly to the session's list cost, which is the authoritative number.